# Five Mistakes to Avoid When Operating an MCP Tunnel

These pitfalls concern MCP tunnels on Claude Platform, which are in research preview.

**1. Investigating a suspected breach while the stack keeps running.** If the tunnel token, TLS keys or proxy host may be compromised, stopping comes first. Helm operators run `helm uninstall mcp-tunnel -n mcp-tunnel`. Compose operators run `docker compose down --timeout 0`, which differs from the plain `docker compose down` of a planned teardown.

**2. Treating `helm uninstall` as the whole decommissioning.** Two steps remain afterward. Archive the tunnel from the **MCP tunnels** list in the Claude Console, then delete the stored credentials:

```bash
kubectl -n mcp-tunnel delete secret \
  mcp-tunnel mcp-tunnel-token mcp-tunnel-cert \
  --ignore-not-found
```

**3. Cleaning up the wrong Compose files.** Deleting `docker-compose.yaml` and `config/` removes no secrets, since they contain none. Keep them if re-provisioning is planned, or discard them. The directory that has to go is `data/`.

**4. Leaving the network open.** A wide `upstream.allowed_ips` value weakens the proxy's primary defense against SSRF (server-side request forgery). Choose the smallest CIDR ranges that include your MCP servers. Separately, confine the proxy and cloudflared to the destinations in the tunnel network requirements, through NetworkPolicy on Kubernetes or host firewall rules on Compose.

**5. Applying Claude Platform steps to Claude Enterprise.** Tracking expiry dates, responding to a compromised MCP tunnel and removing an MCP tunnel each have their own procedure in Claude Enterprise. Confirm which product the tunnel belongs to before copying a runbook.